Before a corrected ID is deployed, the correct MCP tunnel in Claude Enterprise has to trust the install's certificate authority (CA). For installs that brought their own CA or server certificate, the action depends on what an Owner finds on that tunnel's page. A missing CA calls for the Owner to add it. A CA shown as revoked calls for replacement, and adding it is ruled out. The old fingerprint is still needed afterward, in the procedure for revoking the unused credentials.